**Q: I've used Mongo aggregation for years but not its vector search. For a Claude RAG setup, what goes in the index, query vector and path fields?**

The March 2024 Claude Cookbook tutorial "How to build a RAG system using Claude and MongoDB" fills them in this way (Python, PyMongo):

```python
{
    "$vectorSearch": {
        "index": "vector_index",
        "queryVector": query_embedding,
        "path": "embedding",
        "numCandidates": 150,
        "limit": 5,
    }
}
```

The `index` value should correspond to the name you gave the vector search index when you defined it, which is `vector_index` in the tutorial's MongoDB Atlas setup. The `queryVector` field takes the embedding of the user's query, generated there with VoyageAI. The `path` field names the document field that holds the stored embeddings, which is `embedding` in the tutorial's collection.